**My running MCP task in Claude Code apparently wants input from me, but I'm looking at `/tasks` and see no prompt. Also, can I put off answering?**

Close `/tasks` first. An MCP task, a long job run by the MCP server, asks for input through an elicitation dialog, and you won't see that dialog while `/tasks` is open.

You can defer the answer on Claude Code v2.1.324 or later, provided you haven't set Claude to wait for the task's result. Press `Esc` in the dialog to dismiss it for now. When you're ready, run `/tasks`, open that task's details and press `Enter` to bring the question back. Outside an interactive terminal session, check whether you can answer at all, since some sessions cancel the task.